"Why should this company be priced above its peers?" a wealth advisor's client asks, pointing at a fast-growing market leader. The premium/discount analysis in the initiating-coverage skill's valuation reference, part of the equity-research plugin in Anthropic's anthropics/financial-services repository, lists the grounds for moving a trading multiple away from the peer figure. Higher growth supports a higher multiple, which it calls a growth premium. Higher margins do the same under profitability. Larger companies typically trade at a premium, and the reason given is liquidity. Market leaders earn a premium for their position. Geography also matters, in the distinction between developed and emerging markets. The advisor can walk through these five factors in turn, bearing in mind that the repository states nothing in it constitutes investment advice.